Hana, a computer science lecturer, notices that her students jump straight to choosing a database when she assigns an architecture exercise. She is looking for an ordered method that she can show in class.

One such method appears in the system-design skill of the Engineering plugin, published in Anthropic's repository anthropics/knowledge-work-plugins. The skill gives Claude a framework with five numbered steps:

1. Requirements Gathering
2. High-Level Design
3. Deep Dive
4. Scale and Reliability
5. Trade-off Analysis

The order addresses her students' habit. Storage choices appear in step two, after step one has collected what the system does, how it must perform and what constrains it. Details such as the data model and caching come in the Deep Dive, load and failover come in step four, and the fifth step makes the trade-offs of each decision explicit.